# Design note: the tool runner and message threads

**Context.** Message threads are a Claude Messages API beta (header `message-threads-2026-08-12`). The server holds the conversation briefly, and each continue request sends new messages plus the `id` of the previous response. The SDK's beta tool runner uses a thread unless told otherwise. Our agent chats through an SDK thread helper and sometimes needs the tool runner.

**Decision 1: run tools on the existing thread.** The helper can produce a runner bound to itself: `thread.tool_runner()` in Python, `thread.toolRunner()` in TypeScript and Java, `thread.tool_runner` in Ruby and `$thread->toolRunner()` in PHP. Two SDKs take the tools as an argument: C# with `thread.ToolRunner(tools)` and Go with `thread.NewToolRunner(tools)`.

**Decision 2: stage context without a request.** `thread.append(...)` adds messages locally and sends nothing. C# and Go spell it `thread.Append(...)`, and PHP uses `$thread->append(...)`.

**Decision 3: log state from the helper.**

| SDK | Whole conversation | `id` the next turn continues from |
| --- | --- | --- |
| Python, Ruby | `thread.messages` | `thread.previous_message_id` |
| TypeScript | `thread.messages` | `thread.previousMessageId` |
| C# | `thread.Messages` | `thread.PreviousMessageID` |
| Go | `thread.Messages()` | `thread.PreviousMessageID()` |
| Java | `thread.messages()` | `thread.previousMessageId()` |
| PHP | `$thread->messages()` | `$thread->previousMessageId()` |

**Decision 4: opt out explicitly for unthreaded jobs.** Because threading is the runner's default, a job that should run without it disables it when creating the runner:

- Python: `tool_runner(..., thread=False)`
- TypeScript: `toolRunner({ ..., thread: false })`
- Ruby: `tool_runner(..., thread: false)`
- PHP: `toolRunner(..., thread: false)`
- Java: `ToolRunnerCreateParams.builder().thread(false)`
- C#: `ToolRunner(parameters, tools, thread: false)`
- Go: `BetaToolRunnerParams{DisableThread: true}`